Sharpe, drawdown, and turnover, reported in a tear sheet that summarizes a backtest, come at the end of a signal-exploration session in quantitative research. Before that report, Claude has checked the new dataset for gaps, survivorship, and point-in-time integrity, which is the opening step, and has gone on to explore feature-engineering ideas, code the signal, write data-quality checks, and run the backtest. This Claude Code sequence appears in "The AI Investment Firm", Anthropic's guide.